`deployment/$server` refers to the self-hosted Claude Managed Agents server Deployment in the Kubernetes restore commands. Set the variable by looking up the name, then use it to stop the servers once the dispatcher and sandbox pods are down:

```bash
server=$(kubectl -n cma-server get deployment -l anthropic.com/role=server -o jsonpath='{.items[*].metadata.name}')
echo "$server"
kubectl -n cma-server scale deployment/$server --replicas=0
kubectl -n cma-server wait --for=delete pod -l anthropic.com/role=server --timeout=90s
```

Read the `echo` output before you scale. When it's empty, check that `kubectl` points to the right cluster.